**Self-test: model gateways on self-hosted Claude Managed Agents**

Questions 1 to 3 concern the `oauth_exchange` credential supplier, under which the server asks your HTTP callback for a signed assertion and normally exchanges it at an OAuth token endpoint named in the `exchange` block.

**1.** Your callback validates its input strictly and rejects any unexpected key. Is that correct?

*No.* The callback should ignore fields that it doesn't know. The server's `POST` body contains `version` set to `1`, `purpose` set to `"inference"`, a `session` object (`id`, `agent_id`, `environment_id`), a `principal` object (`issuer`, `subject`), and `request_id`.

**2.** The token endpoint needs a flow that the `exchange` fields can't express. What do you change?

*Remove `exchange` from the settings.* The callback then gets the access token on its own and returns it in the `assertion` field. The server sends that value to the gateway.

**3.** The server runs on Kubernetes and needs a client certificate and a client secret. Where do these files go?

*Into a Kubernetes Secret.* Name the Secret in the chart's `server.extensionFiles.secretName`. Then set `cert_file`, `key_file`, and `secret_file` to the files' paths under `/run/cma-server/extension-files/`.

**4.** A different deployment keeps the default `anthropic` provider and sets `ANTHROPIC_BASE_URL` to a gateway's address. All turns fail because the gateway refuses the server-side fallback field or header. Which setting fixes this?

*`inference.model_fallback`.* Set it to `false` in the server's settings file:

```yaml
inference:
  model_fallback: false
```

This fix applies when the fallback field or header is what the gateway rejects.